Diego logs token counts for a research subagent in his Python application and labels the column "tokens for the whole job". The number looks too small for a subagent that made many requests.

The label is wrong. In the Python Agent SDK, both `TaskProgressMessage` (periodic updates on a running background task) and `TaskNotificationMessage` (sent when the task completes, fails, or is stopped) have a `usage` field that reports tool calls, elapsed time, and tokens. Its type is `TaskUsage`:

```python
class TaskUsage(TypedDict):
    total_tokens: int
    tool_uses: int
    duration_ms: int
```

For a subagent, `total_tokens` covers a single API request. In a `TaskProgressMessage` it is the subagent's latest request, and in a `TaskNotificationMessage` it is the final request. Diego renames the column "tokens, last request". On the notification, `usage` can be `None`.